After a week of morning briefings in Claude Cowork, a sales manager named Carlos notices that he gives the same corrections each time: put renewals above new leads and cut the greeting. He has begun keeping the corrections in a text file to paste in.

He can build them into a skill. A plugin skill such as /start, which ships with the Productivity plugin and writes a one-page start-of-day briefing, is a starting point. Carlos can customize it with his own practices and expertise, or save what he has done as a skill of his own. In the task where he gave his feedback, he writes:

```
Make what we've done in this task so far into a skill, or edit the /start skill with my feedback.
```

After a few minutes of conversation, the skill runs with his standards from then on.